**How will my code know that a Claude message thread is gone, and is the conversation lost at that point?**

The signal is a 404 error with the code `thread_not_found`, returned to a continue request. It means the API can no longer continue that message thread (the Messages API beta, header `message-threads-2026-08-12`, that keeps a conversation server-side for a short time). You recover from your own copy with a replay:

1. Assemble the full conversation, including the new messages that you were trying to send.
2. Send it in a fresh request with `"thread": {"type": "create"}`, this time with `system` and `tools` again.
3. On the next turn, continue with `previous_message_id` set to the `id` of that new response.